The ceiling, the signed file of maximum network access per kind of agent, is the security boundary in both the Discover and Run phases, according to the `openshell-policy` README in anthropics/claude-quickstarts. Growing, promoting and shrinking the policy keep an agent's standing access near what it uses, which limits what an accident can touch. They do not defend against an agent turned against its operator, since it can ask for anything inside the ceiling and receive it. The README advises signing only a ceiling you would accept an agent holding in full, and reading the threat model in `ARCHITECTURE.md` before relying on the setup.